**One concept for slash commands and skills, two release channels**

To give users a simpler mental model, Anthropic combined two Claude Code features, slash commands and skills, and stated that behavior did not change as a result. Users who want to choose between the `stable` and `latest` release channels also gained a toggle for doing so, located in `/config`. Both changes shipped in Claude Code version 2.1.3.